The Compliance API keeps working through the Claude Enterprise seat type migration, in which Anthropic converts Standard and Premium seats into usage-based Claude Enterprise seats. Both the organization's access to the Compliance API and all of its existing API keys continue to function afterward. They belong to the things that stay the same on migration day, alongside the organization ID and UUID, user accounts, and admin roles and permissions.